**How do I authenticate to the usage report endpoint on Claude Models on Google Cloud (Anthropic managed)? Admin API key as usual?**

No, use Google Cloud credentials instead of an Admin API key. On Claude Models on Google Cloud (Anthropic managed), you call the legacy Usage and Cost API's usage endpoint, `/v1/organizations/usage_report/messages`, through the organization-level base URL. Permission comes from an IAM role, and `roles/claude.admin` is the only predefined role that allows this call. The usage endpoint is also the only Usage and Cost API endpoint available on that platform.